# Troubleshooting: Fixing One Kind of Ticket Makes Another Kind Worse

**Applies to:** a feature on Claude Platform that answers support tickets with a single Messages API request.

**Symptom.** You add your refund rules to the prompt, and the replies to technical questions get worse. Each later fix repeats the pattern, improving one kind of ticket at the expense of another.

**Check first.** Missed replies alone are not a reason to rebuild. Where replies fall short of your written definition of a good one, improve the request's instructions, help articles and examples before moving up. If the replies then match the definition, ship the single request and stop there.

**Diagnosis.** When you keep trading one fix for another, that is a sign that a single request isn't enough.

**Fix.** Try a workflow, which is several requests sent in an order your code sets. It suits a task that splits cleanly into fixed steps you can write down before the first ticket arrives. Two steps can cover this case:

1. A first request sorts the ticket as a refund, a technical question, or a general question.
2. Your code sends the ticket again in a second request, with the prompt and help articles for that kind.

Refund rules now live in the refund prompt only, so editing that prompt doesn't touch the technical replies.

**When this fix doesn't apply.** A workflow stops fitting when the steps can't be listed ahead of time. One example is a reply that needs Claude to look up the customer's order, where the next thing it checks depends on what the order shows.